`SessionEnd` hooks in Claude Code, which run when a session ends, have a default timeout of 1.5 seconds. The limit applies in three situations: when the user exits, when the user runs `/clear`, and when the user switches sessions with interactive `/resume`. A hook can get more time through its own `timeout` setting or through the `CLAUDE_CODE_SESSIONEND_HOOKS_TIMEOUT_MS` environment variable.